**Why a recipe bot sounds different from the Claude app**

After trying Claude Fable 5 on claude.ai, a solo developer liked its tone and started a cooking assistant on the Claude API with the model ID `claude-fable-5`. To imitate the app, she has been asking the chat window to describe its own hidden instructions and pasting the answers into her notes.

That workaround is unnecessary, because Anthropic publishes the text. On claude.ai and in the Claude apps, Claude Fable 5 runs with a system prompt, meaning the standing instructions that a model receives apart from the user's messages. The prompt appears in the Claude Platform release notes under system prompts, at https://platform.claude.com/docs/en/release-notes/system-prompts/overview, and the `#claude-fable-5` anchor leads to this model's entry. What she reads there is the prompt used on claude.ai and the Claude apps, so she can compare it with the instructions she wrote for her cooking assistant.